**Q: If I push a broken `managed-settings.json`, I assume Claude Desktop just falls back to 30 days for Cowork cleanup?**

It doesn't. Under the HIPAA configuration, if `managed-settings.json` can't be parsed, Claude Desktop skips its check for inactive Cowork (local mode) tasks and deletes nothing. The check requires that Claude Desktop can read `cleanupPeriodDays`, the number of days a computer may keep an inactive task.

A member's own file can cause the same outcome. When no managed `cleanupPeriodDays` value is set, Claude Desktop looks at the member's `~/.claude/settings.json`. If that file can't be parsed, or sets an invalid value, the check is skipped and the tasks stay on the computer. A valid value is a whole number of 1 or more.